Usage limit warnings came to Claude for Government in release 2026.12.22.1. They appeared in Chat, Cowork, and Code when a member neared their 5-hour usage limit or their 7-day usage limit. The release tied the warnings to a minimum app version: Claude Desktop 19.56994.0 or later.